For a live auction site, a developer wants lot details to appear on screen as Claude Opus 4.8 writes them as schema-constrained JSON, and wants strict tool arguments to stream in the same way. The plan is to follow Claude Platform's streaming guidance step by step.

That guidance describes later models. What is documented about streaming structured outputs and streaming strict tool calls covers only models later than Claude 5.5, as do the notes on strict tool inputs for streaming messages and for fine-grained tool streaming. Claude Opus 4.8 falls in the earlier group with Claude Mythos Preview and every model numbered 5.5 or lower. On these models, structured outputs stream in smaller pieces than on later ones. To get the documented behavior, the developer would name a later model in `model` or in a `fallbacks` entry.